Exactly twenty records show up every day in the usage report of a freight-brokerage software company, though about ninety engineers use Claude Code there. The report's author makes one call per day and never asks for more.

The Claude Code Analytics API splits large datasets with stable cursor-based pagination. A cursor is an opaque token, taken from the response's `next_page` field and sent back unchanged as `page`. The follow-up request repeats `starting_at`:

```bash
# First request
curl "https://api.anthropic.com/v1/organizations/usage_report/claude_code?\
starting_at=2025-09-08&\
limit=20" \
  -H "anthropic-version: 2026-10-21" \
  -H "x-api-key: $ANTHROPIC_ADMIN_KEY"

# Subsequent request using cursor from response
curl "https://api.anthropic.com/v1/organizations/usage_report/claude_code?\
starting_at=2025-09-08&\
page=page_MjAyNS0wNS0xNFQwMDowMDowMFo=" \
  -H "anthropic-version: 2026-10-21" \
  -H "x-api-key: $ANTHROPIC_ADMIN_KEY"
```

Both calls use a Console Admin API key. The page size, `limit`, defaults to 20, which explains the capped report, and can go up to 1000.